When an organization restricts providers in Claude Code and a session routes a provider's traffic away from that provider's own service, the session gets in only if its endpoint value is identical to one fixed in managed settings. The administrator fixes it by setting the endpoint variable in a managed `env` block, and that value is called a pin. The rule belongs to `allowedProviders`, the managed-only list of permitted API providers, which requires Claude Code v2.1.285 or later.